**More than 2,000 provider contracts a week**

Negotiating 2,000+ provider contracts every week is the workload that the Claude Resources page attributes to one company's deal-making agent. The contracts feed a larger effort, which is the construction of a national provider network using agents on Claude. The company doing this work, and the owner of that deal-making agent, is Curative.